A food-truck permit helper gets back a turn in which Claude asks for two things at once: open a page, then read it. The developer's plan is to call the API again after the first action and deal with the second later.

The browser use tool (`browser_toolset_20260801`) on Claude Platform needs one `tool_result` for every member `tool_use` block in the turn, and the API rejects the next request if a call goes unanswered. The results go together in one `user` message, each carrying the `tool_use_id` of the call it answers:

```json
{
  "role": "user",
  "content": [
    {
      "type": "tool_result",
      "tool_use_id": "toolu_01NRLabsLyVHZPKxbKvkfSMn",
      "toolset_name": "browser",
      "content": [{ "type": "text", "text": "Navigated to https://example.com/docs" }]
    },
    {
      "type": "tool_result",
      "tool_use_id": "toolu_01UvHU5cDyTZ2vXKf5wCkPqR",
      "toolset_name": "browser",
      "content": [{ "type": "text", "text": "link \"Getting started\" [ref_2]" }]
    }
  ]
}
```

The helper runs both calls in order, collects the results, and sends one request.